Context editing on the Claude API asks a Java developer to pick an edit strategy, meaning the class that says what gets cleared. The request goes to the beta endpoint, `client.beta().messages()`, with a config set in this form:

```java
.contextManagement(BetaContextManagementConfig.builder()...)
```

For tool uses, the Anthropic Java SDK supplies `BetaClearToolUses20250919Edit`. For thinking, it supplies `BetaClearThinking20251015Edit`.